One mistyped digit worries the sole admin of a moving-quote calculator built on Claude. If he saves the wrong network range, will he be able to get back in and correct it?

Not automatically. With IP allowlisting (beta), organization admins are blocked from disallowed addresses like everyone else, and so are owners in a Claude Enterprise organization. An optional way back in prevents the lockout. In the Claude Console, it is the checkbox **Allow admins to access this settings page from any IP address**; in claude.ai, it is **Allow owners to access this settings page from any IP address**. Anthropic recommends making sure that it is selected before saving.

The opening is narrow. From an unlisted address he can reach only the allowlist settings, which is enough to fix the typo. The list should also include the network that he is connecting from.